In a pull request for a city-bus arrival assistant, a reviewer flagged a Makefile target meant to point a saved `ant` CLI sign-in at another workspace. The author had guessed at the syntax and written the setting as a `key=value` pair.

The form that `ant profile set` uses puts the key and then its value as plain positional arguments. The profile, meaning the named sign-in to edit, is identified with the `--profile` flag:

```bash
ant profile set workspace_id wrkspc_01... --profile other-ws
```

Here `workspace_id` is the key, `wrkspc_01...` stands for the value, and `other-ws` is the profile being changed. The reviewer added a second comment: this line updates only the profile config. Credentials issued earlier remain scoped to the previous workspace until someone runs `ant auth login` under `other-ws`.